An organization that first enables HIPAA in Claude on or after December 2, 2026 finds Claude Mobile apps and detectable mobile browsers blocked from the start, because it begins on Block all mobile apps. All other organizations begin on No restriction, including those that enabled HIPAA earlier; applying the HIPAA configuration later leaves their option as it is. Picking another option has no effect on the features the BAA covers. Owners, Primary Owners, and custom roles with Owner access make that choice through the Mobile app restriction setting.